**An API key session can't publish a Claude Code page**

Running Claude Code with an API key rules out publishing pages to claude.ai, and the same is true when the session relies on a gateway token or a cloud-provider credential. The session has to be tied to a claude.ai account, which CLI and desktop app users set up by running `/login`. Claude Tag sessions skip that step. This account requirement is the authentication condition for Claude Code artifacts.